**I rewrite the system prompt every turn to include current state. Is that safe when thinking blocks are in the history?**

Not on a model with preserved thinking. If you send a thinking block back after changing the system prompt, the tools, or a message that comes before the block, the Claude API returns an error containing `The block is bound to a different conversation`. Rewriting the system prompt each turn is one of those three triggers.

For a conversation that is already failing, drop the invalid thinking blocks and it can continue. To prevent the error, change how you deliver state: append updates to the conversation instead of editing what you already sent. The same rule covers edits to your tool definitions and to earlier messages.